**I listed a project's attachments with the Claude Compliance API and assumed one download URL would work for all of them. Do I just send every ID to the same endpoint?**

There are two content endpoints, and the kind of attachment decides which one you call. For an attached file, download the raw binary content with:

```
GET /v1/compliance/apps/chats/files/{claude_file_id}/content
```

For an attached project document, fetch the text content with:

```
GET /v1/compliance/apps/projects/documents/{claude_proj_doc_id}
```

Note that the file path sits under `chats/files` even though the file is attached to a project. The IDs for both calls come from `GET /v1/compliance/apps/projects/{project_id}/attachments`, where an item's `type` is `"project_file"` for a binary file and `"project_doc"` for a plain text document.